**If the environment key never enters the container, what does the worker in there log in with?**

It uses the work item's secret, which Anthropic issues for that session. The example spawn script for Claude Managed Agents (beta) passes five variables and leaves the key on the host:

```bash
exec docker run --rm \
  -e ANTHROPIC_SESSION_ID -e ANTHROPIC_WORK_ID \
  -e ANTHROPIC_ENVIRONMENT_ID -e ANTHROPIC_BASE_URL \
  -e ANTHROPIC_WORK_SECRET \
  -v "/host/outputs/$ANTHROPIC_SESSION_ID":/workspace \
  your-image
```

Running on the secret alone takes `ant` CLI 1.32.0 or later in the sandbox, or 1.33.0 to use memory stores. Should you replace `docker run` with another launcher, pass just those five names. The script's whole environment includes `ANTHROPIC_ENVIRONMENT_KEY`, and the agent's commands can read the worker's environment variables.